**Quick one: two rivals to analyze, one Claude prompt. How many sample blocks?**

One can be enough. A single example format can define the structure for multiple items in the same prompt. Anthropic's market-intelligence example gives only this template:

```text
<competitor>
  <name>Rival Inc</name>
  <overview>A 50-word summary.</overview>
  <swot>
    <strengths>- Bullet points</strengths>
    <weaknesses>- Bullet points</weaknesses>
    <opportunities>- Bullet points</opportunities>
    <threats>- Bullet points</threats>
  </swot>
  <strategy>A 30-word strategic response.</strategy>
</competitor>
```

The prompt then ends with "Now, analyze AcmeGiant and AcmeDataCo using this format." The sample response in that example holds two `<competitor>` blocks, one per company. Both have the same elements as the template, including the nested `<swot>` section with its strengths, weaknesses, opportunities and threats.